**Blocked content that still reaches an agent**

An agent on Claude Managed Agents (beta) can end up reading a blocked site's content through a mirror, a cache, a web archive or an unlisted related domain. A blocklist on a web tool covers only the named hosts plus their subdomains and has no effect on the rest of the web. That limit makes `blocked_domains` unsuitable as a security measure. For `web_search` and `web_fetch`, the list to depend on is the allowlist of trusted hosts, `allowed_domains`.